`sessions.events.list()` and its streaming counterpart `sessions.events.stream()` are the preferred way to receive Claude Managed Agents session events, ahead of hand-rolled HTTP. Raw HTTP code in Python tends to rely on `timeout=(c, r)` in `requests` or on `httpx.Timeout(n)`. Both are per-chunk read timeouts that reset with every byte received, so they do not limit wall-clock time. A connection that trickles data can keep such a client blocked indefinitely.